Opus models before Claude Opus 4.5, Sonnet models before Claude Sonnet 4.6, and Haiku models through Claude Haiku 4.5 default to `keep: {type: "thinking_turns", value: 1}` when thinking is on and no context editing rule for thinking is set. For the Claude API's advisor tool (beta), that default moves the advisor model's quoted transcript every turn, so its cache misses. The advice stays just as good but costs more. Any value other than `"all"` has this effect, so the fix is `clear_thinking` with `keep: "all"`.